A data analyst supporting an agent team gets four questions. Which specialists do most of the work? Did the last change help? Do the tests cover every handoff? What will the next test run use?

Anthropic's single agent loop kit has a script for each in `skill/scripts/`:

- `coupling_map.py` takes a trace export and shows which subagents carry the traffic and which run together.
- `compare.py` puts two eval runs side by side on task completion, latency, model calls, tokens and cost.
- `chain_coverage.py` checks that the eval has a task for every chain of subagents production uses, so a dropped handoff cannot go unseen.
- `estimate.py` gives a token estimate for the next eval run from one already measured, and afterwards shows the estimate next to the actual.

An eval here is the set of test tasks on which the kit scores each change.